Months ago, an admin at a game studio created a custom role meant to give outside developers Claude Code and nothing else. She now sees those developers holding conversations with Claude in the web and mobile apps, though she never switched that on. The cause is a default in Claude Enterprise custom roles: the Chat capability, which gives access to chat on web, desktop, and mobile apps, is enabled by default for all custom roles. That includes roles created before the Chat capability was added.

To restrict chat for this role, she opens Organization settings > Roles, edits the role, and toggles Chat off. Because a member has a feature if any of their custom roles grants it, she should check the developers' other custom roles too.